MSApps Python LSP is a plugin in the Claude marketplace, made by MSApps. Its listing describes it as "real-time Python code intelligence for Claude" and names four capabilities: type errors, go-to-definition, find references and hover. All four come through the Pyright language server, which is the tool the plugin relies on to understand Python code.